**Making every new chat reset to our default model**

*I manage Claude Desktop on third-party (3P) for a team. People switch to Claude Opus 5 for one hard problem, and I'd like their next conversation to begin on our standard model and effort again. Is there a switch for that?*

Yes: set the top-level key `alwaysStartWithDefaultModel` to `true`. Each new conversation and session then opens on your default model, the first entry in `inferenceModels`, at the effort level in `defaultModelEffort`.

```json
{
  "inferenceModels": ["claude-sonnet-5", "claude-opus-5"],
  "defaultModelEffort": "medium",
  "alwaysStartWithDefaultModel": true
}
```

With these values, new work starts on Claude Sonnet 5 at medium effort, while Claude Opus 5 stays in the model picker.